An application security analyst at an online marketplace has two wishes for her automated pull request reviewer. She wants to tell it about extra things to look for, and she wants to adjust what it discards as noise. She needs to know whether both are possible and where they are explained.

The Claude Code Security Reviewer, the GitHub Action in anthropics/claude-code-security-review, supports both custom scanning instructions and custom false positive filtering instructions. The details are in the repository's `docs/` folder.

Each has a matching optional input on the action, with no default value. `custom-security-scan-instructions` takes the path to a text file of custom scan instructions that is appended to the audit prompt. `false-positive-filtering-instructions` takes the path to a text file of custom instructions for the filtering step, which removes low-impact or false-positive-prone findings. The analyst should read `docs/` before writing either file.